Organization-provisioned skills are skills that an Owner on a Claude Team or Enterprise plan deploys organization-wide. A skill is a directory of instructions, scripts, and resources that Claude loads to handle a specific task. On these two plans, skills need **Cloud code execution and file creation** and the switch for plugins and skills to be on for the organization. A skill that your organization requires or manages is one you can't remove from your list.